**Q: In the Compliance API activity feed, how can I tell whether Claude exported an artifact or whether the export came from the artifact's page?**

Look at `acted_through` on the `claude_artifact_exported` activity returned by `GET /v1/compliance/activities`. A value of `claude_tool` means Claude made the export. In that case the `actor` field identifies the person Claude acted for, or the agent Claude acted as. A null value means the export came from an artifact's page or from the artifact's code, so null alone doesn't distinguish those two origins.

The field is always present, so test its value, not whether it exists. `unspecified` is also a listed value, and more values may be added over time, so your parser should tolerate strings it doesn't recognize.

```json
{
  "type": "claude_artifact_exported",
  "acted_through": "claude_tool"
}
```